**Message threads: measured effect on time to first token**

Message threads, the Claude API beta that avoids resending a conversation, were tested in the Claude Cookbook's latency notebook (published November 2, 2026) on Haiku 5.5 at low effort, with thinking disabled and caching on. Time to first token (TTFT) was measured on calls after the first. Latency varies with service conditions, so results may not replicate.

| Scanned pages | Prompt tokens | TTFT without thread | TTFT with thread | Request size |
|---|---|---|---|---|
| 4 | 30,165 | 0.61s | 0.40s | 5.6 MB → 0.3 KB |
| 8 | 49,209 | 0.82s | 0.48s | 11.2 MB → 0.3 KB |
| 16 | 87,297 | 1.27s | 0.63s | 22.3 MB → 0.3 KB |